The console and `cma-server-admin` are two tools that come with self-hosted Claude Managed Agents. The console is a webpage at the server's address. People sign in to it through your identity provider, then create agents and run sessions. `cma-server-admin`, the admin CLI, creates environments along with their environment keys, the credentials held by workers that poll the server. It runs on Linux, both x86-64 and Arm, and on macOS with Apple silicon.